A news-digest service fans articles out to several models, all told to skip reasoning, and its alerts show the error text without the model name. One alert reads:

```text
"thinking.type.disabled" is not supported for this model. Thinking defaults to adaptive mode when not specified; use "thinking.type.enabled" with "budget_tokens" for extended thinking.
```

This wording identifies the model. On the Claude API, it is the 400 `invalid_request_error` that Claude Mythos Preview returns when a request tries to turn thinking off by sending the `thinking` type `"disabled"`. The cause is that Claude Mythos Preview always thinks.

The digest service should change only the requests bound for that model: drop the `thinking` field from them and choose a lower `output_config.effort` level.